**Trying Claude out as a Claude API builder**

An organization interested in building with the Claude API may want to experiment with Claude and see what it does. Anthropic provides a place for that inside the Claude Console, the same product that handles API key creation, team users and billing setup. The area meant for this kind of experimentation is called the Workbench.